**Q: I thought every Claude Tag Bundle could have its repos edited over the API. One of ours keeps returning 400 even with a valid body. Why?**

Not all of them can. Some Claude Tag Bundles are managed in claude.ai, and the Claude API's beta Update Bundle Repositories endpoint (`POST /v1/organizations/claude_tag/bundles/{bundle_id}/repositories`) responds with HTTP 400 when the target is one of those, so that is worth checking.

A 400 from this endpoint has other possible causes too, such as `repository_not_available` for an added entry naming nothing your organization can use. Look at `error.details.error_code` in the response body to see whether a specific code was returned.